A team deploying on Microsoft Foundry, Claude Platform on AWS, Amazon Bedrock, the Claude API, or either the Google-managed or Anthropic-managed form of Claude Models on Google Cloud can stream status lines during Claude's thinking as a beta. The `bedrock-runtime` endpoint offers the beta too, though a Claude 4.6 or earlier model there, such as Claude Haiku 4.5, might refuse `thinking-display-titles-2026-12-01` with a 400 error. Dropping the header and switching `thinking.display` away from `"titles"` is the workaround. The feature is named thinking titles.